**Q: Streaming from the Messages API, and the first event of my tool call has `"input": {}`. Did Claude forget to pass arguments?**

Claude didn't forget, because an empty `input` is what that event normally holds. The first event of a streamed tool call is `content_block_start`. Its `content_block` contains the type `tool_use`, the call's `id`, the tool's `name` and an empty `input`:

```json
{"type": "content_block_start", "index": 0,
 "content_block": {"type": "tool_use", "id": "toolu_01",
                   "name": "lookup_project_status", "input": {}}}
```

The arguments come afterward, in pieces, through `content_block_delta` events. From the opening event you can already read which tool Claude chose, here `lookup_project_status`.